**Does a slash command load differently as a skill?**

When a Claude Code plugin author chooses between the legacy command format and the skill format for a user-invoked slash command, the choice affects where the file sits and nothing about how it is loaded. That claim comes from the example-command skill in the example-plugin of `anthropics/claude-plugins-official`, which says of the two formats: "both are loaded the same way; only the file layout differs." The legacy format it refers to is `commands/example-command.md`, and the functionally identical skill format is `skills/<name>/SKILL.md`.